**Getting Claude to bundle tool calls**

When Claude keeps sending independent tool calls in separate responses, a developer can give it one more tool whose only job is to accept a list of other tool calls. Claude then fills that list with the operations it wants, for example two `set_reminder` invocations, and sends them together. This developer-written wrapper is known as a batch tool. It appears in the Claude Academy course "Claude with Google Cloud's Vertex AI", which presents it as an effective workaround for encouraging Claude to parallelize operations.